A monitoring view that Aaliyah wrote shows each session on Claude Platform with its threads nested underneath. When one thread ends, her code marks the whole session as finished, since it only looks at the session's identifier.

The fix lies in a field she is not reading. In the Claude API's beta webhooks, the `session.thread_terminated` event (`BetaWebhookSessionThreadTerminatedEventData`) carries `session_thread_id`, the ID of the session thread the event refers to. It also has `session_id`, `organization_id`, `workspace_id` and `id`.

```json
{
  "type": "session.thread_terminated",
  "organization_id": "<organization ID>",
  "session_id": "<session ID>",
  "session_thread_id": "<session thread ID>",
  "workspace_id": "<workspace ID>",
  "id": "<session ID>"
}
```

She finds the parent row with `session_id` and closes only the child row matching `session_thread_id`. The deprecated `id` would not help: it holds the ID of the resource named by the type's prefix, which is the session.